**Claude Code automation and permission tools**

`.claude/skills/`, `.claude/agents/` and the `--agent` flag are Claude Code's key automation tools. A custom skill is created by adding a `SKILL.md` file under `.claude/skills/<name>/`. `/permissions`, auto mode and `/sandbox` are the key permission tools. Sandboxing is off by default and may be disabled by an organization's policy; a "not available" response likely means an admin has not enabled it for the workspace.